Consider a service that reaches Claude through Vertex AI and needs a spend profile. Two dependable places to look are the `usage` objects that the service has logged and the billing view that the cloud platform provides. The same holds for Amazon Bedrock and Microsoft Foundry. These fallbacks matter because traffic on the three platforms may be missing from Usage and Cost Analytics API reports, whose documentation page leaves them unlisted. It is worth checking whether an accessible organization's reports do show the traffic.